**Q: We already tag content with Microsoft Purview labels. Can Claude Desktop's Microsoft 365 connector skip anything with certain labels, email included?**

Yes, with `sensitivityLabels`, which Claude Desktop v5.11492.0 (2026-11-12) added to the configuration reference for third-party deployments (those that use the organization's own model provider). Set it on the built-in Microsoft 365 entry of `managedMcpServers` and list the Purview labels. It then blocks OneDrive and SharePoint files and Outlook email that carry any label you listed.

Update your devices before relying on it. Versions of Claude Desktop before 5.1231.0 block only files, or block nothing at all, so labeled Outlook email isn't blocked on those versions.